Lights and thermostats in a smart-home demo are controlled by functions that the model calls. While trialing Claude with OpenAI client code, the developer hits two problems: one call arrives with arguments that don't fit the declared schema, and a request that insists on a function call is rejected.

Both match known limits of the Claude API's OpenAI SDK compatibility layer. First, the function-calling `strict` parameter is ignored there, so the tool use JSON (the arguments for a call) is not guaranteed to follow the supplied schema. Schema enforcement comes from the native Claude API with structured outputs.

Second, on some Claude models a `tool_choice` that forces a tool call returns a 400 error. That covers both `"required"` and a named function. Setting `tool_choice` to `"auto"` instead avoids that error.